The Kubernetes setting `dispatcher.retentionDays` in self-hosted Claude Managed Agents defines the idle limit for sessions' `/workspace` files in days. Its effect on a paused agent deserves a check on any release other than the latest. Operators on such a release should find out whether the setting can delete files while the pause is still in effect, rather than only after the unpause.